**Glossary entry: per-message effort**

*Per-message effort* is a Claude API capability, in beta on select models, in which a `system` message inside `messages` carries a new effort level. That level governs later turns of the conversation. The top-level effort value on the request stays as it was, and so does every message before the change. Since nothing earlier in the prompt differs, the cached prefix still matches and the prompt cache is kept. Requests opt in with the `mid-conversation-output-config-2026-07-01` beta header.